**Q: What audio format and transcript language does the Zoom plugin's no-SDK RTMS example ask for? The numeric codes are hard to read.**

Those choices are made in the media handshake (DATA_HAND_SHAKE_REQ) of the manual RTMS WebSocket example in the Zoom plugin for Claude (anthropics/knowledge-work-plugins). It sets `payload_encryption: false` and requests raw audio at 16kHz, mono, in L16 PCM, as a mixed stream delivered in 20ms chunks. Transcripts are requested as text in English, with `enable_lid: false` keeping the language fixed so that it does not switch automatically.

```javascript
payload_encryption: false,
media_params: {
  audio: {
    content_type: 2,            // RAW_AUDIO
    sample_rate: 1,             // 16kHz
    channel: 1,                 // Mono
    codec: 1,                   // L16 (PCM)
    data_opt: 1,                // Mixed stream
    send_rate: 20               // 20ms chunks
  },
  transcript: {
    content_type: 5,            // TEXT
    src_language: 9,            // English
    enable_lid: false           // Fixed language, no auto-switch
  }
}
```